**Q: Isn't Claude Code strictly for code repos? I keep a folder of markdown notes and would love help reorganizing it, but I also edit those notes in another app while I work.**

It isn't limited to code. Claude Code works in any directory, so you can start it inside a notes vault, a documentation folder or any collection of markdown files. There it searches, edits and reorganizes content just as it would with source code.

Editing in another application is fine too. Claude reads files fresh on each tool call, which means a change you make elsewhere becomes visible to it the next time it reads that particular file.